**I assumed that because Fundraise Up for Donors appears in the Claude marketplace, Anthropic has confirmed its tools work properly and will stay the same. Isn't that how it works?**

No. The listing for Fundraise Up for Donors, a plugin that lets an AI assistant find nonprofits on the Fundraise Up platform and initiate donations, carries a warning that says otherwise. It tells users: "Only use plugins from developers you trust." The reason given is that Anthropic does not control which tools developers make available. Anthropic also cannot verify that those tools will work as intended, or that they won't change. Under that warning, the decision to use the plugin depends on whether you trust its developer.